Revenue at Tobias's wholesale coffee roastery went up this quarter, and he can't say why. It might be one café chain ordering more, or it might be the new espresso blend. He also has no sense of whether his results are good for a roaster in his part of the country.

Both questions fall within what the Intuit QuickBooks Plugin for Claude does. It can break down sales by customer, which would show whether the café chain accounts for the rise, or by product, which would show the espresso blend's share. The purpose of the breakdown is to see what is driving revenue. For the second question, the plugin can benchmark his results, comparing them against similar businesses in his industry and region.